Kwame, a site reliability engineer, wrote two small programs for his company's rollout of Claude Code in the terminal: one for the model connection and one for the headers of the telemetry export. He assumed that entering them centrally was the whole job.

The Enterprise Admin Console has a field for each: **Helper script** on the **Connection** page and **OTLP headers helper script** on the **Telemetry & updates** page. Claude Code checks both scripts before it runs them, so Kwame should review these settings and install the helpers before developers sign in.

A computer applies either field only if it accepts the organization's commands. If the **Helper script** is missing from a computer, Claude Code in the terminal doesn't use the organization's connection there, and `/status` names the setting.